In a youth soccer league's app, an assistant posts schedule changes to a team messaging service. Some coaches have linked their own account, the club has a shared one, and the developer wrote branching logic to pick a token before each run.

Claude Managed Agents (beta) handles the choice through the `vault_ids` list passed when a session is created. A vault is a stored collection of credentials, referenced by ID. In the Python SDK:

```python
session = client.beta.sessions.create(
    agent=agent.id,
    environment_id=environment.id,
    vault_ids=[coach_vault.id, club_vault.id],
)
```

If more than one listed vault contains a matching credential, the first vault with a match wins. With this ordering, a coach's own login is used when it exists, and the club's login applies when the coach's vault has no match. A single-vault session simply passes `vault_ids=[vault.id]`. The vault reference is set per session, so one agent can serve every coach.